**Q: The agent in Anthropic's long-horizon coding demo keeps getting refused when it tries to patch `tests.json` with `jq`. That has to be a bug, doesn't it?**

No, the refusal is deliberate. In riv2025-long-horizon-coding-agent-demo, the archived repository Anthropic built for the AWS re:Invent 2025 demo, the security layer blocks any bash command that touches `tests.json` through `sed`, `awk`, `jq`, `python3`, redirection or similar means. The coding agent is required to change that file with the Edit tool, backed by screenshot verification. The repository's ONBOARDING.md guide mentions this for developers who are debugging test failures and wondering why the agent can't "just fix" the JSON from the shell.